`compact_20260112` is the edit type that turns on compaction, the Claude API's beta server-side summarization of earlier context. In the Anthropic Python SDK it goes in the `edits` list of `context_management`. The request also needs the beta flag `compact-2026-01-12` and is sent through `client.beta.messages.create`. The example uses Claude Opus 5.6, which supports the feature.

```python
response = client.beta.messages.create(
    betas=["compact-2026-01-12"],
    model="claude-opus-5-6",
    max_tokens=16000,
    messages=messages,
    context_management={"edits": [{"type": "compact_20260112"}]},
)
```